User Consent and Control is one of the key security principles of the Model Context Protocol (MCP), the open protocol linking LLM applications to external data and tools. It says that users must explicitly consent to and understand all data access and operations. Users must also retain control over what data is shared and what actions are taken. Implementors should provide clear UIs for reviewing and authorizing activities.